A food truck operator runs three sites, and one of them was closed all week. He wants to know whether that site will drop out of his sales table, and whether he can trust the total at the bottom.

Two sanity checks in the report-builder skill, from Anthropic's Small Business plugin, cover these worries, and Claude runs them before showing results. The first concerns empty groups. A location with no sales in the period should appear with a zero rather than vanish, because a disappearing row reads as a data problem. His closed site therefore stays in the table. The second concerns totals that don't tie. If the grouped rows don't sum to the total, Claude says so "rather than publishing a number you can't defend."